**Q: Found this in our logs. Is it a rate limit, meaning we should slow down and retry?**

```text
Your credit balance is too low to access the Anthropic API. Please go to Plans & Billing to upgrade or purchase credits.
```

That text concerns money, not request speed. Claude API requests return it when the organization's credit balance is exhausted, so slowing down won't clear it.

If your Claude Console organization receives monthly API credits from a Claude Max, Ultra, or Team plan, requests stay stopped until the next monthly credits arrive. To resume sooner, purchase credits or turn on auto-reload on the Console Billing page, `platform.claude.com/spending/billing`.